A lecturer preparing a class on computational biology wants a first-hand comparison showing how far computers have come at working out the shapes of proteins. Professor Sarah Kummerfeld of the Garvan Institute of Medical Research offered one in Anthropic's customer Q&A on Garvan and Claude. Noting that machine learning has been used in this space for a long time, she recalled working on protein structure prediction twenty-five years before the interview. Researchers then "thought we were doing pretty well, getting about 60% accuracy." By the time of the interview, she said, the models were so much better that protein structure could actually be predicted using machine learning without doing an experiment. The 60% figure is her recollection of that earlier work.